**Output.ai plugin: just a few scaffolding commands, correct?**

No, the set is larger and covers more ground than that. The Claude marketplace listing for Output.ai, a workflow development toolkit for Claude Code, counts 40+ slash-command skills. Scaffolding is one of four areas that those skills cover; the other three are debugging, evaluation and credential management. The skills ship alongside the plugin's 5 specialist agents (planner, builder, debugger, prompt writer and quality reviewer) and a SessionStart hook that loads Output SDK conventions automatically.